**Keeping Claude to two approved tools**

A bookstore's shopping assistant should use only two tools from a remote inventory server that offers many more. The old code did this with `tool_configuration.allowed_tools: ["tool1", "tool2"]` in the server entry, and the developer needs the same restriction after leaving the deprecated `mcp-client-2025-04-04` header for `mcp-client-2025-11-20`.

The MCP connector, the beta Messages API feature that links Claude to remote Model Context Protocol servers, now expresses an allowlist in an `mcp_toolset` object inside `tools`. The pattern turns everything off with `default_config.enabled: false`, then switches on chosen tools by name in `configs`:

```json
{
  "tools": [
    {
      "type": "mcp_toolset",
      "mcp_server_name": "example-mcp",
      "default_config": {"enabled": false},
      "configs": {
        "tool1": {"enabled": true},
        "tool2": {"enabled": true}
      }
    }
  ]
}
```

Here `example-mcp` is the `name` of the bookstore's entry in `mcp_servers`. Any tool missing from `configs` stays disabled.